Protein QC in the totalVI CITE-seq reference of the scvi-tools skill, part of Anthropic's Bio-Research plugin, makes two checks. It prints the minimum and maximum protein counts per cell. It then prints the mean count of every protein whose lowercased name contains "isotype" or "control", since isotype controls should have low counts.

```python
protein_counts = adata.obsm["protein_expression"]
print(f"Protein counts per cell: min={protein_counts.sum(1).min():.0f}, max={protein_counts.sum(1).max():.0f}")

protein_names = adata.uns["protein_names"]
for i, name in enumerate(protein_names):
    if 'isotype' in name.lower() or 'control' in name.lower():
        print(f"{name}: mean={protein_counts[:, i].mean():.1f}")
```